An art school lecturer is preparing a seminar on whether talking to a machine can count as making art. She wants a real project by a known creative figure, ideally one her students can alter themselves instead of only looking at it.

Music producer Rick Rubin's "The Way of Code" fits. The project paired 81 meditations with interactive artifacts that anyone can reshape with Claude. Artifacts are creations, such as apps, tools and games, that Claude builds through conversation with no coding needed. Anthropic featured the project in its June 25, 2025 artifacts announcement and described it as exploring how conversation itself becomes a form of creative expression. Since anyone can reshape the pieces with Claude, her students can each take one and change it as part of the seminar.